**My lookup table has no entry for the ref Claude just sent. Should I guess the nearest element, or skip the call?**

Do neither; answer with an error result. The Claude API has no way to detect a stale or unknown element reference in the browser use tool (`browser_toolset_20260801`), since your executor holds the mapping from references to nodes. Reporting the problem falls to you:

```json
{
  "type": "tool_result",
  "tool_use_id": "toolu_01D7FLrfh4GYq7yT1ULFeyMV",
  "toolset_name": "browser",
  "is_error": true,
  "content": "Error: ref_3 is stale or not found on the current page. Re-read the page to get fresh references."
}
```

Supported models such as `claude-opus-5-5` then read the page again to get fresh references. If more calls follow in the same turn, don't run them; answer each with `is_error: true` and `Not executed: an earlier action in this turn failed.`